**Reference table: where a custom Agent Skill lives and who shares it**

A custom Agent Skill is one that you write yourself. Each product surface stores such Skills on its own, and none of them syncs with another.

| Surface | How the Skill gets there | Sharing |
|---|---|---|
| claude.ai | Upload as a zip file | Not carried over to the Claude API |
| Claude API | Upload through the Skills API (`/v1/skills`) | Workspace-wide: every workspace member can access it |
| Claude Code | Directory on the filesystem | Personal in `~/.claude/skills/`, project-based in `.claude/skills/`, or shared through Claude Code plugins |
| Claude Models on Google Cloud (Anthropic managed) | Belongs to one workspace | Set by IAM roles, which apply across the Google Cloud project |

**Reading the first two rows.** The gap runs both ways. A Skill uploaded to claude.ai needs a second upload for the API, and a Skill uploaded through the API does not appear on claude.ai.

**Reading the Claude Code row.** These Skills are plain files, kept apart from both claude.ai and the API. Claude Code also ships with one Skill you don't need to add: the open-source Claude API skill, which gives Claude current API reference material, SDK documentation and best practices for eight programming languages. The same Skill is installable from https://github.com/anthropics/skills.

**Reading the Google Cloud row.** An IAM role covers every workspace in the project. Placing two teams' Skills in two workspaces therefore does not separate who can read, use or manage them. Two separate Google Cloud projects are what provide separate access.